Tomasz leads integrations at a software company and must estimate the work of placing Zoom Contact Center inside the company's internal support portal. He needs to know which kinds of messages his page will deal with. The Zoom plugin's Contact Center Web Reference Map, in Anthropic's knowledge-work-plugins repository, describes the event surface of Smart Embed in four groups. The first is init/config events, and the map names both: `zcc-init-config-request` and `zcc-init-config-response`. The second is engagement and channel events. The third covers contact search request/response patterns, and the fourth covers resize and interaction events. Tomasz turns those four groups into four line items. Because the map spells out event names only for the init/config pair, he assigns a developer to read https://developers.zoom.us/docs/contact-center/smart-embed/ for the rest.